A technical editor reviews drafts in Confluence and wants an integration that highlights an awkward sentence and pins a note to it, just as he does by hand. He needs to know whether that is possible before he plans the work.

The Confluence reference in the confluence-api skill, part of Anthropic's claude-tag-plugins repository, describes two comment types. Footer comments form the page-level thread at the bottom of a page. Inline comments are anchored to highlighted text and are created from the editor. The reference says the API can read inline comments and reply to them, but can't anchor a new selection.

By that account, the editor's integration can read existing inline notes through `GET /api/v2/pages/{id}/inline-comments` and answer them, while the highlighting itself starts in the Confluence editor. General feedback on the whole draft can go into the bottom thread with `POST /api/v2/footer-comments`.